`render_report.py` is the script in the Claude Security plugin for Claude Code that generates the machine-readable companions to the scan report: the JSONL, the SARIF and the stamp. It builds them from two inputs, `findings.json` and `votes.json`. The plugin's report spec tells the Security Lead, the agent writing `CLAUDE-SECURITY-RESULTS.md`, not to hand-write any of these three outputs and not to restate the JSONL in the markdown report, which is the part a person reads.